Removing a member from a Claude Team plan ends that person's access immediately. Canceling the Team plan subscription behaves differently, because it leaves the team's access to Claude in place until the current billing cycle ends. The two actions therefore have different timing: member removal takes effect at once for that one person, while cancellation lets the team finish out the cycle.